A greenhouse-automation company has an agent drafting irrigation schedules, and its developer wrote a small loop that dumps whatever the agent has said so far into a text file. He can read along, but he has no way to say "skip the orchid house."

The agent runs as a Claude Managed Agents session, and the `ant` command-line tool has a command for watching one and stepping in by hand:

```bash
ant beta:sessions connect sesn_011CZkZAtmR3yMPDzynEDxu7
```

`ant beta:sessions connect` attaches the terminal to a session that already exists. It loads the transcript up to that point and keeps following it live as the agent works. From there he can send a message, interrupt the agent, or allow or deny a tool call that is waiting for approval. The command requires version 1.32.0 or later of the `ant` CLI, so an older install must be updated first.